**What a grading model needs to be told**

An AI model asked to evaluate another model's solution should be told which role to take, what the original task was, which AI-generated solution it is judging, and exactly what format its answer must have. A role can be set with a sentence such as "You are an expert code reviewer." These four elements make up a comprehensive grading prompt for a model grader, as taught for prompt evaluation in Claude Academy's course on Claude with Google Cloud's Vertex AI.